**`StringEquals` and `StringEqualsIfExists` in the Anthropic CMEK policy**

`StringEquals` and `StringEqualsIfExists` are the two condition operators in the AWS KMS key policy statement that limits a customer-managed encryption key (CMEK) to specific Claude Platform workspaces. The first matches the Anthropic organization ID on `kms:EncryptionContext:anthropic:org_uuid`. The second matches compartment IDs, which identify workspaces, on `kms:EncryptionContext:anthropic:compartment_uuid`. Each value is written as an array.

```json
"Condition": {
  "StringEquals": {
    "kms:EncryptionContext:anthropic:org_uuid": ["<ORGANIZATION_UUID>"]
  },
  "StringEqualsIfExists": {
    "kms:EncryptionContext:anthropic:compartment_uuid": ["<COMPARTMENT_UUID>"]
  }
}
```